Users of Claude Desktop on 3P who open Code sessions over SSH sometimes have to sign in to Google separately on every Linux or macOS host:

```
gcloud auth application-default login --no-launch-browser
```

That step is needed when the app's Google sign-in token remains on the user's own computer, which happens on Vertex AI or when the scopes are wider than the defaults. Claude Models on Google Cloud with its default scopes is different: the SSH sessions reuse the app's sign-in. The sign-in in question is the one enabled by `inferenceVertexOAuthClientId`.